A logistics company runs its route-planning agents on self-hosted Claude Managed Agents in a Google Kubernetes Engine (GKE) cluster. The operations lead has booked a maintenance slot to keep up with GKE's automatic upgrades, and wants a checklist so that nothing is found missing halfway through.

The job is the move from the Agent Sandbox add-on's `v1alpha1` API to `v1beta1`, which GKE's upgrades put in its place. The sandboxes, the pods where workers run an agent's shell and file tools, have to move with it. Before starting, the team needs:

- A server that already runs the latest release
- That release's archive, with its images pushed
- Helm 3, or Helm 4.1.1 or later
- Cluster administrator rights

The company syncs its manifests with Argo CD. Any automated sync of that kind must be turned off, and it stays off until its source matches the changes made during the move.